**After the TurboTax rollout, did Intuit say anything about how it views Anthropic's upcoming Claude models?**

Nhung Ho, Intuit's Vice President of AI, offered a forward-looking comment in Anthropic's case study on Intuit: "We are incredibly excited about Anthropic's current Claude models and future developments, as each advancement has the potential to unlock more capabilities." Ho's remark covers both existing Claude models and later ones, and it speaks of potential without naming particular models or planned features. Intuit had integrated Claude into Intuit Assist for TurboTax to generate federal tax explanations for millions of customers.